While maintaining a Zoom integration he inherited, a site reliability engineer finds that he must fetch the secret key belonging to one connector and later change it. The Zoom Conference Room Connector (CRC) API gives an API connector's private key its own path, according to the Zoom plugin's reference in Anthropic's knowledge-work-plugins repository:

```
GET   /crc/api_connectors/{connectorId}/private_key
PATCH /crc/api_connectors/{connectorId}/private_key
```

He replaces `{connectorId}` with the connector's ID. GET retrieves the key, and its operation ID is `GetanAPIConnector'sprivatekey`, spelled with an apostrophe. PATCH updates the key under the operation ID `UpdateAPIConnectorPrivateKey`. These two operations belong to the Api Connector tag, which has 7 operations in all, and the reference advises confirming exact scopes on the Zoom API Hub operation page before implementation.